**Skimming the Reprise plugin's tool list on the Claude marketplace, it looks like every name starts with one of just two prefixes. Am I reading that correctly?**

Yes. The tools listed for Reprise, the plugin for building product tours and live sales demos, sort into two name families. One family is prefixed `clone_`, and it includes `clone_get`, `clone_list`, `clone_path_get` and `clone_session_end`, along with groups that start with `clone_debug_`, `clone_request_` and `clone_snippet_`. The other family is prefixed `injection_`, with names such as `injection_adapter_read`, `injection_capture_build` and `injection_dataset_create`. Of the 24 tools on the listing, 17 begin with `clone_` and 7 begin with `injection_`.